**Getting the start-of-line pause back in Claude Code's screen reader mode**

Screen reader users may notice that, since Claude Code 2.1.287, new or changed lines are written straight away. Earlier versions held the cursor at the beginning of the line for a moment before writing, and that pause was removed by default. Users who want it again can set `CLAUDE_AX_PREPARK_MS` to the value `50`, written `CLAUDE_AX_PREPARK_MS=50`.